A freelance translator wants to message her Claude Code session from her phone through a chat bot. She has a long code from BotFather, Telegram's bot-creation account, and doesn't know where it goes.

The Telegram plugin in Anthropic's claude-plugins-official GitHub repository includes a user-invocable skill named `configure` for this step. It sets up the Telegram channel by saving the bot token and reviewing the access policy. She runs it inside Claude Code:

```
/telegram:configure 123456789:AAHfiqksKZ8...
```

The skill's description lists when to use it: when the user pastes a Telegram bot token, asks to configure Telegram, asks "how do I set this up" or "who can reach me," or wants to check channel status. The same command therefore also serves her later, when she wants to see who can message the bot.